Keeping a custom Zoom layout identical for everyone involves the developer's own backend. Typically the host decides when the layout changes and sends those changes out over that backend, with Socket.io and WebSocket being the options that the Zoom plugin's Immersive Experiences guide mentions. This broadcast serves a requirement the guide sets for Zoom Layers API experiences, namely that every participant renders the same layout and is in immersive mode.